"It has worked for a year, so it must be valid," argues the lead on a screenwriting assistant. When a writer fixes a typo in an earlier message, the app overwrites that message in the stored history and continues. On Claude Sonnet 4.6 the Messages API never objected.

That record says little about Claude Sonnet 5.6. When a `thinking` block is sent back to this model, the API runs a prefix check confirming that the system prompt, tools and all earlier messages are unchanged, and by default a mismatch returns a "bound to a different conversation" 400 error. Claude Sonnet 5, Sonnet 4.6, Sonnet 4.5, Sonnet 4 and Haiku 4.5 don't run this check. Claude Sonnet 5.5 and Haiku 5.5 might accept a request that Sonnet 5.6 rejects.

Before switching, the team should stop overwriting history, send the correction as a new message, and test on Claude Sonnet 5.6 itself, outside a batch.